Marta runs IT for a logistics company on a Claude Enterprise plan. Her usage charts show that activity climbs every month, yet when the CFO asks what people actually get done with Claude, she has only numbers and a few hallway anecdotes.

The feature that fills this gap is surveys, in beta for Claude Enterprise plans and unavailable during the beta to organizations using customer-managed encryption keys (CMEK). Surveys let admins put short questions in front of users inside the product and then review the aggregated answers in the Admin console. They sit in the Analytics section. The two tools answer different questions: usage analytics measure how much a team uses Claude, and surveys reveal what people do with it and which obstacles they hit. Marta opens Analytics > Surveys and clicks "New survey" to begin.